**Pulling a GitHub repository or adding a PyPI package during a Skill run**

Whether Claude can pull a GitHub repository, or add a package from PyPI or npm, while working with an Agent Skill is decided by where the Skill runs. Skills execute in a code execution environment whose limitations differ by platform. Through the Claude API, none of these actions is possible, since that environment lacks network access and runtime installation. The platform that supports all three is claude.ai.